An operations manager at a landscaping firm must decide which office tasks go to an AI model. She has been handing over everything or nothing, and neither approach works.

In the 4D framework taught in Claude Academy's AI Capabilities and Limitations course, this decision belongs to Delegation, and knowledge unevenness is core to it. An AI model is well stocked on some topics and thin on others. Knowing which is which tells her when to hand off, when to supply context herself, and when to go elsewhere.

Sorting her list gives three groups. She hands off a general explanation of lawn aeration, a mainstream and stable topic. She supplies context for a quote by attaching the firm's own price sheet. For a watering restriction the town changed last month, she goes elsewhere and calls the town office.